**Q: I've been using Anthropic's knowledge-work-plugins sales plugin for a while, and I assumed `crm-hygiene-check` goes in and fixes my messy opportunity records. Is that right? And how is it different from `pipeline-review`?**

No, `crm-hygiene-check` is read-only. It audits opportunities in your CRM (customer relationship management system) for three kinds of problem: missing fields, stale dates and stage mismatches. The audit itself does not change records.

The `pipeline-review` skill answers a different question. It reports the health of the pipeline stage by stage, covering coverage, aging, conversion and at-risk deals. So `crm-hygiene-check` tells you whether the opportunity data is complete and consistent, and `pipeline-review` tells you how the pipeline is doing.